**Q: Can someone walk me through everything that happens between a user clicking Send and seeing Claude's reply, in a chat app on Amazon Bedrock?**

A typical chat application using Claude with AWS Bedrock follows seven steps:

1. The user submits a message in your web interface.
2. Your server receives a request containing that text.
3. The server calls AWS Bedrock using the Bedrock client.
4. That request includes the user message and a model ID, which picks a model such as Claude Haiku or Claude Sonnet.
5. The chosen model processes the request and generates text.
6. AWS Bedrock returns an assistant message holding the generated response.
7. Your server forwards the response to the user's browser.